**Q: If I create my CMEK key in a non-US region, does Anthropic run the encryption operations in that region too?**

No. On Claude Platform and Claude Enterprise, Anthropic processes all encryption operations for customer-managed encryption keys (CMEK) in US regions, wherever your key is located. The key's region and the processing region are separate things.

You're still free to keep the key outside the US, at some cost in latency. Each time Anthropic wraps or unwraps a data key (a key that encrypts your stored data), it makes a round trip to your key management service (KMS). If latency matters to you, Anthropic's CMEK setup instructions for each KMS name the lowest-latency regions.